**Pre-registration in MCP authorization**

Pre-registration is a client registration approach in Model Context Protocol (MCP) authorization in which the client ID is set up in advance, along with credentials if they're needed. These values can be built into the client or entered by the user. Credentials belong to the authorization server that issued them. For that reason, MCP clients must store them by `issuer`, the authorization server's identifier, and must never use them with another authorization server.